A default with an escape hatch is the preferred way for an Agent Skill to recommend a tool: one approach for the normal case, plus a stated alternative for a specific exception.

````markdown
Use pdfplumber for text extraction:
```python
import pdfplumber
```

For scanned PDFs requiring OCR, use pdf2image with pytesseract instead.
````

Here pdfplumber is the default and the OCR line is the escape hatch. Multiple approaches should appear only when necessary, because an open-ended list of libraries is confusing.